A developer for an online furniture retailer has been rolling out Anthropic's enterprise safeguards for a product-description generator that runs Claude on Amazon Bedrock. Bedrock shows the status `enabled`, so she is about to mark the ticket done. One item on her list, storage, is still untouched.

The ticket should stay open. Enterprise Frontier Safeguards (EFS) on Amazon Bedrock, which is in beta, becomes live only when the customer connects its own Amazon S3 bucket. Bedrock can display EFS as `enabled` before that connection has been made, so the status alone doesn't prove that EFS is working.

To finish, she connects an S3 bucket that the retailer owns, following AWS's setup guide at https://docs.aws.amazon.com/bedrock/latest/userguide/anthropic-efs-enterprise-data-controls.html, which covers storage for EFS on Bedrock. She also rewrites the ticket's acceptance test from "status reads `enabled`" to "our own S3 bucket is connected."